An operations analyst at a law firm, Fatima, is checking Anthropic's claude-for-legal repository against its documented layout. Two plugins lack a configuration file that the layout shows, and she has started drafting a bug report.

The absent file is `hooks/hooks.json`, a plugin's hook configuration. The repository's CLAUDE.md covers exactly this case: `hooks/hooks.json` is missing in two plugins, and the missing files are not a bug, because hooks are optional. The same document's layout notes that most plugins ship only an empty stub of the file.

CLAUDE.md puts the matter in its list of "Things to leave alone." Fatima can discard the report, and she has no reason to add the file to those two plugins just to make the folders match.